With Zapier already linked to Claude, a plumbing dispatcher expects her scheduling app to work and asks where to type its password. The answer from Anthropic's build-connector skill, in the small-business plugin, is that she signs in on Zapier's page and never in chat.

To connect the app's own account, Claude calls `manage_zapier_connections` with the `selected_api`, the app identifier returned earlier by `discover_zapier_actions`. That call checks the connection. If none exists yet, it returns an auth URL, which Zapier's own error text calls `connectAuthUrl`. Claude shares the URL and asks the dispatcher to confirm once she has connected on Zapier's page. Nothing can run until she does, and for that reason the skill treats her click as the natural consent moment.